Only one lookup in a research lab's Terraform code needs an extra beta header value, and the lab's systems administrator would like to set it on that lookup alone, leaving the provider's settings as they are.

The `anthropic_beta_workspaces` data source of the Anthropic Terraform provider, which is in public beta, accepts its own optional `betas` argument. It is a list of strings, and its values are sent in the `anthropic-beta` header. They are sent in addition to the provider's `betas`, so whatever the provider already sends goes along as well.

```hcl
data "anthropic_beta_workspaces" "lab" {
  betas = ["efs-2026-10-01"]
}
```

The value shown has a documented effect on this data source: Terraform reads each Workspace's `inference_data_privacy` attribute only if `efs-2026-10-01` is in `betas`.